**Q: Streaming works through our gateway, but its non-streaming route returns junk. Can I stop Claude Code from ever using that route?**

Mostly. When a streaming request fails, Claude Code falls back to retrying it without streaming. If that retry gets a success status with a body that isn't a Claude API message, the turn ends with "API returned an empty or malformed response". When only the non-streaming route through your gateway is broken, turn the fallback off with this environment variable:

```text
CLAUDE_CODE_DISABLE_NONSTREAMING_FALLBACK=1
```

One exception remains. If the streaming endpoint itself returns `404`, Claude Code still falls back to a non-streaming request even with the variable set, so the setting can't guarantee that the route is never used.